**When an event runs longer than its documents**

Rain pushed a tennis tournament back two days, and the fan app's questions about the draw sheet started failing. The developer had given the sheet a three-day lifetime at upload and now wants to extend it.

The Claude Platform Files API doesn't allow that. A file's expiry is fixed by `expires_in_seconds` at upload and can't be changed later. After it passes, any Messages API message that references the file's `file_id` fails.

The fix is to upload the sheet again and use the ID returned by that upload. In Python:

```python
from pathlib import Path

draw = client.files.upload(
    file=Path("draw_sheet.pdf"),
    expires_in_seconds=604800,  # 7 days
)
print(draw.id, draw.expires_at)
```

Uploading is free. For events with uncertain end dates, the developer can choose a longer value, up to 7,776,000 seconds (90 days), or omit the parameter so that the file persists until deleted.